"Ask first" is the middle tier in Claude Academy's example nonprofit AI use policy, sitting between the encouraged uses of Claude and the not-permitted ones. It holds work that is legitimate but higher-stakes, and that usually only a few people or one team need. Before starting, a staff member brings the use case to the policy owner, the person named as responsible for the policy. They agree on guardrails together, and the decision is written down so that the next person with the same need doesn't have to ask again.